An appliance-repair chatbot opens every conversation with the same long service manual and relies on reuse of that opening to keep calls efficient. Monitoring shows that whenever the bot drops to normal pace during busy hours, the manual is processed as if it had never been seen. Nothing in the prompt changed.

The cause is the change in speed. The bot sends `speed: "fast"` to Claude Opus 5.5 to use fast mode, and on a rate limit error it retries without that parameter. Prompt caching reuses a previously processed prompt prefix, but requests at different speeds do not share cached prefixes. A fallback from fast to standard speed therefore results in a prompt cache miss.

The alternative is to stay at fast speed and let the SDK retry the `429`, up to two times by default. The `retry-after` delay for fast mode rate limits is typically short.